**Q: I keep hearing about a content-creation skill that Anthropic published for marketers. Where does it live, and what does it cover?**

The `content-creation` skill belongs to the marketing plugin in Anthropic's GitHub repository anthropics/knowledge-work-plugins, in the file marketing/skills/content-creation/SKILL.md. It supplies guidelines and frameworks for creating marketing content across channels, covering six content types: blog posts, social media, email newsletters, landing pages, press releases and case studies. The plugin is primarily designed for Cowork, Anthropic's agentic desktop application, and also works in Claude Code. These commands install it:

```bash
claude plugin marketplace add anthropics/knowledge-work-plugins
claude plugin install marketing@knowledge-work-plugins
```